**Q: We run LiteLLM in front of Claude Desktop, and I'd rather not ship a search API key to every laptop. Is there a way?**

Use gateway-side search. In Claude Desktop on third-party (3P), an inference gateway that can execute searches itself keeps the search key on the server, so the key never reaches end-user devices.

On LiteLLM proxy server, the setup has two parts: enable `websearch_interception` in `callbacks`, and configure a search backend in the proxy. When the model makes a `web_search_20250305` request, the gateway intercepts it, runs the search, and returns the results to Claude Desktop. You configure this option in the gateway, and the backend is whatever the gateway is wired to.